Three values are enough to create an issue in the Canopy project management app: the project's UUID, an issue type and a summary of 1 to 255 characters. Priority becomes 'Medium' when omitted, and labels and components start as empty arrays. Optional extras include `storyPoints` between 0.5 and 100, `assigneeId`, `epicId`, `parentId`, `sprintId`, `dueDate` and a non-negative integer `timeEstimate`. The Canopy build plan in Anthropic's archived `riv2025-long-horizon-coding-agent-demo` repository encodes this as the Zod object `CreateIssueSchema`, which includes these lines:

```typescript
projectId: z.string().uuid(),
type: IssueType,
summary: z.string().min(1).max(255),
priority: Priority.default('Medium'),
storyPoints: z.number().min(0.5).max(100).optional(),
timeEstimate: z.number().int().min(0).optional(),
```